`traces.endpoint_url`, the custom traces URL on a Claude API telemetry destination, accepts `null`. In an update, `null` removes the custom URL, after which the API posts traces to the destination's base `endpoint_url` plus `/v1/traces`. In a create request, `null` has the same effect as omitting the field. If this URL is the only thing that changes, the destination's registered headers are kept.

```json
{ "traces": { "endpoint_url": null } }
```